**Q: Last I knew, Claude Desktop exports had 100 MB limits, and one unreadable file could drop all of a project's files. Still the case?**

Neither holds any longer. For third-party deployments, Claude Desktop v6.6395.0 (2026-11-17) removed the 100 MB limits on project files, attached files and output files in an export, the feature tied to `claudeAiImport.exportEnabled`. An export can hold up to 20 GB of files, which is the most that an import accepts.

The same release addressed the second problem: a file or sub-folder that can't be read no longer leaves out all of a project's files.